# Worked Example: Tracing Tokens Through an Anthropic Federation Rule

An Anthropic federation rule mints OAuth access tokens for external OIDC identities whose verified JWT (JSON Web Token) meets its conditions. This example follows a hypothetical rule as the Anthropic Terraform provider's `anthropic_federation_rule` data source (public beta) would show it.

**Subject.** Suppose `match.subject_prefix` is `repo:my-org/my-repo:ref:refs/heads/main`, the documented example value. It does not end with `*`, so the JWT's `sub` claim must equal it exactly, and a subject ending in `refs/heads/main-old` fails. With the value `repo:my-org/my-repo:*`, the comparison becomes a prefix match and both subjects pass.

**Other claims.** Suppose `match.claims` holds one `{claim: value}` pair. The top-level claim of that name must be a string that equals the value exactly. Had the claim been a non-string value, the map could not match it, and the rule would need `match.condition`.

**Target.** The documentation says to check the `type` of `target` before its other fields. Here it is `service_account`, so minted tokens act as the account whose tagged ID is in `target.service_account.service_account_id`. The neighboring `service_account_name` is the display name at read time and is ignored on writes.

**Lifetime.** Suppose `token_lifetime_seconds`, the lifetime of access tokens minted via the rule, is 900. Minted tokens are capped at `max(60, min(this value, 2 × remaining assertion validity))` seconds.

| Remaining assertion validity | Doubled | `min` with 900 | Cap after `max` with 60 |
|---|---|---|---|
| 3600 s | 7200 | 900 | 900 s |
| 300 s | 600 | 600 | 600 s |
| 20 s | 40 | 40 | 60 s |

Only in the first row does the cap reach the configured 900 seconds.